**What travels to Claude when a customer presses enter**

The newest line a customer typed is never sent alone in Anthropic's Python support chatbot. It is first recorded at the end of the stored conversation:

```python
self.session_state.messages.append({"role": "user", "content": user_input})
```

After that, the entire `session_state.messages` list goes to the Claude API, with the reply limited by `max_tokens=2048`. Should the result, `response_message`, contain `"error"`, processing stops and the caller receives `f"An error occurred: {response_message['error']}"`. This sequence is the beginning of `ChatBot.process_user_input(user_input)`.